**Q: I assumed that enabling Resumable Messages would let me use message threads on Claude Models on Google Cloud (Google managed), since `thread` is one of the fields a resuming request may change. Does the beta unlock them?**

It doesn't. Message threads are unavailable on Claude Models on Google Cloud (Google managed), and turning Resumable Messages on or off makes no difference. The `thread` field does appear among the fields that a resuming request, one that continues a paused turn with a resumption token, is permitted to change. That general rule doesn't bring threads to a platform that lacks them.

Resumable Messages itself is supported there in beta, under the header `resumption-2026-10-08`, so you can still resume turns on this platform without threads. Amazon Bedrock (`bedrock-mantle` and `bedrock-runtime`) has the same limitation on message threads.